Multiple Agent Skills can be listed in a single Claude Messages API request, and combining them fits tasks that cross document types or domains. Good pairings include data analysis in Excel with presentation creation in PowerPoint, report generation in Word with export to PDF, and custom domain logic with document generation. Skills that the task will not use should be left out, because including them impacts performance.